**Q: I'm adding a test that asserts every response in our Claude tool-use loop contains a thinking block, since we run at `max` effort. Safe assertion?**

That test will be unreliable. Higher effort makes Claude think more readily and at greater length, but it does not guarantee thinking on each request. In a tool-use loop, follow-up requests that only process tool results can skip thinking at any effort level, `max` included. A response with no thinking block after a tool result is therefore expected behavior on models that support effort, not a sign that your `output_config.effort` value was ignored. Effort governs how much work Claude puts into the whole response, including text and tool calls. Write your parsing and tests for the Messages API so that thinking blocks are optional on those turns.